Priya's mobile team lints every proposed command before Claude Code runs it. The lint step sometimes takes too long, and Claude then reports calls refused with `the hook did not finish`. She has been re-sending the same request and hoping that the step finishes faster.

In Code Mode, the experimental Claude Code feature in which Claude makes tool calls from JavaScript, this error means that a `PreToolUse` hook timed out or an agent hook ended without a decision. Priya has two direct fixes. She can raise the hook's `timeout` so that it has time to decide. On a `command` or `http` hook, she can instead set:

```json
"onFailure": "continue"
```

On v2.1.329 or later, that value sends the call on to permission checks when the hook times out or fails another way. If the check is an agent hook and still gives the error, she should move it to a `command` hook.